**Comparison: ViBench and the evaluation loop behind Replit Agent**

Michele Catasta, President & Head of AI at Replit, presented two pieces of his team's evaluation work at Anthropic's Code with Claude event. Evaluations, or evals, are tests of how well a model or AI product does its job. According to the session's description, building evals that predict how a model will really perform in production is something most teams shipping AI products can't do, and Catasta explained how his team closed that gap.

| | ViBench | The evaluation loop |
|---|---|---|
| What it is | A public vibe-coding benchmark from Replit's team | An offline/online evaluation loop that sits behind Replit Agent |
| What it does | Scores whether the generated app works | Is described as turning weeks of engineering into compounding overnight gains |
| Role in the session | The means by which Catasta's team closed the gap between evals and production performance | The evaluation process that backs Replit Agent |

The two differ in kind. ViBench is a benchmark, and it is public. Because it covers vibe coding, where an AI generates the app, the thing it scores is that app, and the question it asks is whether the app works. The loop is a process tied to one product, Replit Agent, and it has both an offline and an online side.

The statement about speed belongs to the session's description, which says the loop "turns weeks of engineering into compounding overnight gains."